Teams that call Claude's Messages API on Microsoft Foundry, on Claude Models on Google Cloud (Google managed or Anthropic managed), on Claude Platform on AWS, on Amazon Bedrock, on Amazon Bedrock (bedrock-runtime), or directly on the Claude API can all have tool parameters streamed to them as they are generated. Skipping the server's buffering shortens the wait for a large parameter's first fragment. Each of these seven platforms offers the behavior as fine-grained tool streaming.